A freelance web developer named Aoife juggles four client projects. Before leaving a Claude Code session she types a note to herself in a scratch file, because she can never remember where things stood when she comes back.

Claude Code 2.1.108 (April 14, 2026) added the recap feature, which provided context when returning to a session. It was configurable in `/config`, and Aoife could also request one manually by typing:

```
/recap
```

Users with telemetry disabled had an extra step in 2.1.108: they could force the feature on with the `CLAUDE_CODE_ENABLE_AWAY_SUMMARY` environment variable. That changed a day later. Version 2.1.110 (April 15, 2026) enabled session recap for users with telemetry disabled (Bedrock, Vertex, Foundry, `DISABLE_TELEMETRY`), with an opt-out through `/config` or `CLAUDE_CODE_ENABLE_AWAY_SUMMARY=0`.